The Trend panel is the second half of the Operations Command Center dashboard from `morning-plant-pulse`, a skill in Anthropic's Claude for Manufacturing plugin. It shows OEE and its three components, output against plan, and downtime minutes for the last 14 and 30 days, along with week-over-week movers, all taken from stored day records. A day with no data appears as a gap, never a zero. On a first run the skill back-fills the days that the exports fully cover. With no history, the panel says so and week-over-week is skipped instead of being shown empty.